Attaching a policy to a custom tool in Managed Agents became possible on 2026-12-09 through the field `permission_policy`, and Managed Agents sessions and deployments received `async_tools` on that date too. More broadly, tool results started carrying `status`, a tool named `wait_20261101` appeared, and `capabilities.async_tools` was introduced. Together these made up the async tools and custom tool policies support in version 2.18.0 of `ant`, Anthropic's command-line tool.